**One-to-one DMs with Claude Tag**

A one-to-one direct message (DM) between `@Claude` and a user who has connected a Claude account runs on that user's own claude.ai account, the same way a Claude Code session on the web does. The session uses the user's credentials and personal connectors, including MCP servers they added, and it can reach only what their accounts can. Results are attributed to the user, apart from pull requests, which the Claude GitHub App authors. An organization Owner can turn off DMs for the whole organization.